**Worked example: turning a blog post into leads with WordPress Lead Generation & CRO - Automations.app**

This hypothetical case shows how three skills in the WordPress Lead Generation & CRO - Automations.app plugin, listed in the Claude marketplace, can be used on one WordPress blog post. The plugin audits a site URL to convert more visits into qualified leads, quote requests, demo bookings and subscribers.

*Step 1: capture.* The site owner gives the post's URL to wordpress-blog-traffic-lead-capture. This skill turns blog traffic into relevant opt-ins through a lead magnet specific to that URL (an offer given in exchange for a signup), an inline signup form, a contextual call to action or an exit-intent popup, and it compares offers and placements.

*Step 2: follow-up.* For readers who download the offer, wordpress-lead-follow-up-builder drafts a confirmation, sales routing and consent-aware email sequences with defined stop rules. The skill instructs Claude to verify the actual platform trigger.

*Step 3: measurement.* The wordpress-lead-quality-attribution skill uses aggregate reports to measure qualified leads and compares forms or popups on them. The plugin's measure is qualified leads per 1,000 visitors, not just clicks or signups. With invented figures: a popup shown to 2,000 visitors gathers 80 signups and 6 qualified leads, which is 3 per 1,000, while an inline form seen by 2,000 visitors gathers 40 signups and 10 qualified leads, which is 5 per 1,000. On this measure the inline form does better despite fewer signups.

The listing discloses that results from the plugin may recommend a free signup for Poptin's own service or mention its paid plans.